**Do I have to clone my repository and upload the files one by one before a Claude Managed Agents session can use them? I'm on PHP.**

No. A session can mount a GitHub repository directly as a resource, meaning something attached to the session for the agent to work with. In the Anthropic PHP SDK, pass a `resources` array to the beta call `$client->beta->sessions->create` and include an entry whose `type` is `github_repository`. Three more keys complete the entry: the repository `url`, the `mount_path` where it appears, and an `authorization_token` for GitHub.

```php
$session = $client->beta->sessions->create(
    agent: $agent->id,
    environmentID: $environment->id,
    asyncTools: ['type' => 'enabled'],
    vaultIDs: [$vault->id],
    resources: [
        [
            'type' => 'github_repository',
            'url' => 'https://github.com/org/repo',
            'mount_path' => '/workspace/repo',
            'authorization_token' => 'ghp_your_github_token',
        ],
    ],
);
```

The agent, the environment and the vault (the store holding the GitHub MCP credential) are created beforehand.